After a merger, one of Kwame's reseller clients trades under a new title. He administers the platform through which the client gets Claude access, and he wants the client's record to show the new title without disturbing anything else.

The Claude API's Update User Profile endpoint, `POST /v1/user_profiles/{user_profile_id}`, handles this through its optional `name` body parameter. A user profile is a record of an entity that a platform serves through the API, such as a company that it resells Claude access to. When `name` is present, it replaces the stored name, and when it is omitted, the name is left unchanged. The type is string or null. A string must be 1 to 255 characters long, so an empty string falls below the minimum.

```json
{"name": "Harbor and Finch Logistics"}
```

The profile's other fields keep their values.